Under every answer, a pyrotechnics-history trivia app prints "Written by Claude Fable 5.2", copied from the constant used to build the request. Since the app added a backup model for declined prompts, that credit line is sometimes wrong.

The label should come from the response. With the Claude API's beta refusal fallbacks (`"fallbacks": [{"model": "claude-opus-4-8"}]` plus the header `anthropic-beta: server-side-fallback-2026-07-01`), a request that safety classifiers decline on `claude-fable-5-2` is re-run on the fallback model in the same call. The top-level `model` field of the response shows which model produced the message, and that can be the fallback rather than the one requested.

```bash
echo "$response" | jq -r '.model'
echo "$response" | jq -r '.stop_reason'
```

The second line matters before printing any credit: `"refusal"` on the final response means every model in the chain refused.